The ranking tier of a Claude API cost analysis is set by the data in hand, and it fixes how a savings ceiling (the most that one cost-cutting change, or lever, could save) may be written. With usage and cost reports, the ceiling is a dollar range labeled `measured`. With only the application's own `usage` logs or a bill total reported by the user, it is a percentage of the current bill. With neither, when the analysis rests on reading code, it is a relative bucket such as "largest", "medium" or "small".